An IT director at a 14,000-person insurer was planning a gradual summer rollout of Claude Code and Claude Cowork. He needed to know how long the free starting usage would be on offer and whether every employee could be covered.

The Claude Enterprise per-seat activation credits promotion, announced on June 2, 2026, was set to run from June 2 to July 2, 2026. It gave $1,000 in usage credits to each eligible new Claude Code or Claude Cowork user on a usage-based Claude Enterprise plan, for up to 10,000 seats per organization. A company of his size exceeded that cap, so the promotion could not reach all 14,000 people. Credits were issued when an eligible user sent a first message, so any rollout wave scheduled after July 2 fell outside the announced dates. Anthropic's changelog entry also stated that terms apply.